A handler for a streamed Claude API response has to know whether the block that just ended held reasoning or the answer. The Claude Cookbook's Python example, which streams extended thinking from Claude Sonnet 5.5 with `client.messages.stream`, solves this by remembering the kind at the moment the block opens. That kind, such as `thinking`, `redacted_thinking` or `text`, is read from `event.content_block.type` on the `content_block_start` event and kept in a variable until `content_block_stop`.

```python
current_block_type = None
for event in stream:
    if event.type == "content_block_start":
        current_block_type = event.content_block.type
    elif event.type == "content_block_stop":
        print(f"--- Finished {current_block_type} block ---\n")
        current_block_type = None
```